Stream resumption on the Claude Messages API lets a streaming request to a Claude 4.5 or earlier model carry on from the point where it stopped. It applies after network issues, timeouts or other errors, and its benefit is that the entire response does not have to be re-processed. The resumption point is the most recent text block, because tool use and thinking blocks cannot be partially recovered. Streams that use structured outputs or strict tools are excluded: their partial output is discarded and the request is repeated.